**Worked example: one sentence through the brand-review skill**

Suppose a marketer runs `/brand-review`, from the marketing plugin in Anthropic's knowledge-work-plugins repository, on a draft that opens: "It's easy to find the blind spot in your reports with [a term coined by a competitor]." The draft and the ratings below are illustrative.

Three pieces of the skill's guidance apply. It says to avoid ableist language, naming "crazy", "blind spot" and "lame" as examples. It recommends "simple" or "straightforward" over "easy", since what is easy differs from person to person. It also advises against competitor-coined terms, because using them reinforces that competitor's positioning.

Claude is told to report each issue in the Detailed Findings table, whose columns are Issue, Location, Severity and Suggestion:

| Issue | Location | Severity | Suggestion |
|---|---|---|---|
| Competitor-coined term | Opening sentence | High | Use the brand's preferred category framing |
| "blind spot" | Opening sentence | Medium | Write "gap" |
| "easy" | Opening sentence | Low | Write "straightforward" |

The ratings draw on the skill's three levels. High covers anything that contradicts brand voice, contains compliance risk or significantly undermines messaging. Medium means inconsistent with guidelines but not damaging, and Low marks a minor style or preference issue.

For the top 3-5 highest-severity issues, the skill has Claude show the original text next to a suggested revision. With three findings in one sentence, that could read:

- **Before:** "It's easy to find the blind spot in your reports with [a term coined by a competitor]."
- **After:** "It's straightforward to find the gap in your reports with [the brand's preferred term]."